**Off by default on your own server**

Clients of a newly installed self-hosted Claude Managed Agents server can't yet upload images or documents for an agent, because the server has nowhere to keep them. The operator fixes this by pointing the server at a bucket. If the servers all sit on one host, a directory will also do. That location is called the file store, and providing it turns on the Files API, a preview feature on self-hosted servers.